**Just opened a fresh workspace. Is there something I need to install or upload before an agent can handle PDFs and Word docs with Anthropic's skills?**

Nothing needs to be created or uploaded. Claude Managed Agents (beta) has pre-built Anthropic skills for common document tasks, and every workspace already has them:

| Short name | Document type |
| --- | --- |
| `pptx` | PowerPoint |
| `xlsx` | Excel |
| `docx` | Word |
| `pdf` | PDF |

The creation step applies only to custom skills, the ones you author yourself. For your case, put `pdf` and `docx` in the agent's `skills` array when you create the agent, each with the type `anthropic`. Amazon Bedrock is an exception to this flow, since agents there get skills from folders, without the Skills API.